Three different problems in an LLM gateway test can lead Claude Code to the same message. The session may have no credential, in which case nothing is sent, the gateway log stays empty, and the variable exports need repeating in the test shell. The gateway may want the key in `x-api-key`, shown by its own `401` naming that header and solved with `ANTHROPIC_API_KEY`. Or the gateway's upstream provider credential needs repair, shown by a logged `401` from `api.anthropic.com` or the provider's endpoint. In each case Claude Code reports `Not logged in`, so read the log before changing anything.